**Decision guide: which math-olympiad verifier pattern to run**

This guide matches situations to checks in "Verifier Patterns — Olympiad Subset", a reference file of the math-olympiad plugin in Anthropic's claude-plugins-official repository. All of the checks are done by reasoning alone.

**You have reached a positive finding.** Run Pattern 18 (tautological reduction) and Pattern 19 (derived obstruction vs base obstruction).

**The proof feels too short.** Run Pattern 40.

**A claim rests on small cases.** Use Pattern 17, "Test past the first nontrivial block". Ask what makes those cases easy, find the parameter value where the degeneracy disappears, and require the claim to survive at least one case beyond it. Checking m = 1, 2, 3 for "all blocks have rank 1" sees only 1×2 blocks in the file's example, and the first 2×2 block, at m = 4, breaks the claim.

**One obstruction has killed 3 or more independent approaches.** Pattern 19 sends you back to the original object, before any reduction, to compute the disputed property there. A reduction may have produced a proxy that alone carries the obstruction: det(Hessian) = 0 for log(2πm−θ), but det = −1 for the base phase nθ − t·log(n).

**A cited theorem matches in wording but fits oddly.** Pattern 10, "Same keywords, different theorem", has you state what the proof needs and what the theorem gives, checking pointwise vs averaged, uniform vs almost everywhere, and finite vs asymptotic. The weaker version may close a gap, or the gap may be real.

**Σₖ Xₖ = O(1) is called too hard because absolute values sum to O(K).** Pattern 22 splits Xₖ into mean and fluctuation and computes the mean over the varying parameter. If orthogonality or equidistribution forces it to zero, you face √K terms or better rather than K terms of size 1, so rewrite the target.